**WRTN user numbers?**

Anthropic's customer case study on WRTN, the consumer AI aggregator in South Korea and Japan, put the figure at 4.5 million monthly active users served with Claude. It credited WRTN with two other results alongside that number. The company provided AI interactions in traditional Korean across entertainment, companionship and productivity use cases, and it was rapidly closing the gap with larger competitors in the Asian market. The 4.5 million figure and the competitive claim both come from the case study and describe WRTN at the time it was written.